**Q: I push to my branches constantly. If we enable Claude's Code Review, is it stuck reviewing every single push?**

Reviewing every push is only one of three choices. Code Review, the Anthropic-hosted pull request review service on Team and Enterprise plans, can be set to run:

- once when a PR opens
- on every push to the PR
- only when someone comments `@claude review`

The Owner of your Claude organization decides the timing while setting the service up, after installing the Claude GitHub app and choosing the repos it watches. If you would rather ask for each review yourself, the third option fits, because a review then starts only after this comment appears on the pull request:

```
@claude review
```